To prevent scope creep during implementation and to set stakeholders' expectations, a product requirements document (PRD) can state what a feature will not do in this version. Such items are called non-goals, and 3-5 of them should appear, each with a short explanation: too complex, premature, not enough impact, or part of a separate initiative. The recommendation and its rationale come from Anthropic's write-spec skill in the product-management plugin.